Three runs, three nearly identical timings. Oleg, a data engineer, had asked his team of Claude agents to list a few capital cities, once with no clock, once told that time matters, and once with a time allowance. He was ready to conclude that none of it works.

His test question was the problem. The Claude Cookbook's multi-agent latency notebook (Python) compares three arms: no clock, a shared clock plus one sentence of latency pressure, and a clock line carrying a latency budget. It advises picking work where thoroughness and speed pull against each other, because a task with nothing to trade looks the same in every arm.

Oleg should retest with something the team could investigate either briefly or at length, using his own tools and question. The notebook defaults to `claude-fable-5-1`, and the approach has not been fully tested on Claude Opus 5 and earlier models.